**I'm new to TestDino and have no idea what my project's ID is. If I ask Claude to add a manual test case anyway, how is it supposed to find the right project?**

The testdino-manual-tests skill, part of the TestDino plugin, handles this at the very start of its preferred flow. Step one tells Claude to call the TestDino `health` tool if `projectId`, the identifier of your project, is not known. According to the TestDino plugin's README, a `health` check should return your identity, the connector scope, and the `projectId` values usable in follow-up prompts. The step is conditional: it applies only when `projectId` is missing. You can also run the check yourself with the README's prompt:

```text
Use the TestDino connector. Call health and tell me which projects I have access to.
```